The JP inference profile and the AU inference profile each cover a pair of AWS regions for the Messages API in Claude in Amazon Bedrock. An inference profile is an Amazon Bedrock mechanism that routes requests across multiple regions inside one geography. JP is listed for Tokyo (`ap-northeast-1`) and Osaka (`ap-northeast-3`). AU is listed for Sydney (`ap-southeast-2`) and Melbourne (`ap-southeast-4`). US and EU are the other two profiles.